A parser that turns Claude activity records into a readable timeline suddenly meets memory entries with no person attached, and its "who did this" column comes up blank.

Those records come from the Compliance API Activity Feed, and the cause is a change made on September 28, 2026. For memory activities produced by Anthropic's bulk migration off the legacy memory experience, the feed began recording a `system_actor` whose `service` is `memory-migration`. Before that date, the same kind of activity carried a `user_actor` for the user who owns the memory.

The parser should recognize the `system_actor`, read its `service`, and label the row as migration work. Older rows call for caution. Activities that were already recorded were not relabeled, so a memory activity from before the change can show a `user_actor` even though the migration produced it.